Shortly after Felix pushed his hobby chatbot to a public GitHub repository, its calls to Claude stopped working, and an email from Anthropic arrived. He had committed his credential along with the code.

What he saw was Anthropic's partnership with GitHub at work, run through GitHub's Secret scanning partner program. GitHub actively scans public repositories for exposed Claude API keys. When it detects one, it notifies Anthropic immediately. Anthropic then deactivates the exposed key automatically to prevent potential abuse, and the affected user receives a detailed email notification about the incident. The scanning covers public GitHub repositories and is an extra layer of protection on top of careful key handling. Felix needs a different key to continue, and he should supply it through an environment variable, keeping any `.env` file listed in `.gitignore`.